**What it takes to give a colleague access to a Claude project**

Two conditions determine whether you can let a coworker into your Claude project. First, you need to be on a Team or Enterprise plan, and the coworker must be a user in your organization. Second, your admin must not have disabled the capability. If you meet the plan requirement and still can't share, the admin may have turned off project sharing.